# Compliance API and Analytics API in Claude Enterprise: A Comparison

Anthropic lists two APIs among the visibility and logging features of Claude Enterprise, its plan for giving an organization's employees access to Claude. They differ in the kind of data that they return.

| | Compliance API | Analytics API |
|---|---|---|
| What it provides | Programmatic access to activity logs, chats, files, and projects | Aggregated adoption and engagement data |
| Nature of the data | The logs and the content itself | Figures in aggregate |

A team that wants to retrieve activity logs, chats, files, or projects from code uses the Compliance API. A team that wants to see how widely Claude has been adopted, and how engaged its users are, turns to the Analytics API, whose data is aggregated.

The two APIs sit alongside two other visibility features: audit logs and OpenTelemetry. Anthropic says that this visibility data feeds the tools an organization's security team already runs, namely DLP (data loss prevention), SIEM (security information and event management), and monitoring tools. Anthropic also notes that audit logs are currently available on Claude Enterprise only.

Visibility is a separate category from data controls. The data controls in Claude Enterprise are custom data retention, customer-managed encryption keys, and US-only inference. Data retention controls carry the same note as audit logs: Anthropic says that they are currently available only on Claude Enterprise.